`client.messages.parse()` is the Anthropic Python SDK method that requests structured outputs, the feature that makes Claude's response follow a JSON schema. It is called on a client created with `Anthropic()`, and its `output_format` argument takes a Pydantic `BaseModel` class that defines the schema.

```python
from pydantic import BaseModel

client = Anthropic()


class APIResponse(BaseModel):
    status: str


response = client.messages.parse(
    model="claude-opus-5-6",
    max_tokens=1024,
    output_format=APIResponse,
    messages=[{"role": "user", "content": "Write an API response status."}],
)
```